The last task in extending Enterprise Frontier Safeguards (EFS) to your own employees is confirming the result. This applies when your business serves Claude to customers and keeps staff usage in a separate organization, called the internal organization. With the beta EFS program set up in one of that organization's new workspaces, open the EFS setup guide and follow the steps under "Check your setup".